**Who made the key versus whom it acts as**

Owen, a team lead at a game studio, has just switched off an API key and wants to know whose identity its requests were running under. He starts reading the creator field, then realizes that this answers a different question.

In the `BetaAPIKey` object returned by the Claude API's beta Disable API Key endpoint (`POST /v1/organizations/api_keys/{api_key_id}/disable`), the field he needs is `principal`. A principal is the User or Service Account that the API key acts as. For a User, the object has the `type` `"user_actor"` and a `user_id`:

```json
"principal": {
  "type": "user_actor",
  "user_id": "user_01WxYzAbCdEfGhJkMnPqRsTu"
}
```

The field is `null` if the key is not bound to a principal, so Owen's code must handle three cases: a User, a Service Account, or none. The actor that created the key appears separately in `created_by`.